Smart summary in the Zoom Windows Meeting SDK has its own getter, `GetMeetingSmartSummaryController()`, but the controller list in the Zoom plugin of Anthropic's knowledge-work-plugins repository, dated to SDK v6.7.2, labels it deprecated. AI Companion features appear in that list as a separate entry with no such label. An app reaches them by calling `GetMeetingAICompanionController()` on the meeting service, which returns an `IMeetingAICompanionController`.